Mermaid Chart is a plugin listed in the Claude marketplace for working with diagrams written in Mermaid syntax. According to its listing, the plugin validates Mermaid syntax, renders diagrams as high-quality SVG, and displays them instantly in an interactive UI. Inside that interface, the listing says, users can preview a diagram, zoom, and iterate on it in real time.